**How do I stop a Message Batch I already submitted from Java?**

*I kicked off a batch with the wrong prompt. Can I call it off with the Claude Java SDK?*

Yes. The Message Batches API, which processes Messages API requests asynchronously, has a cancel call. In the Claude Java SDK it is `client.messages().batches().cancel(...)`. Pass it the batch's ID, which you get from `batch.id()` on the `MessageBatch` object returned at creation. The call hands back another `MessageBatch`, so you can inspect the batch's state straight away.

```java
import com.anthropic.models.messages.batches.MessageBatch;

MessageBatch canceled = client.messages().batches().cancel(batch.id());
```

The argument is the ID and not the `MessageBatch` object itself, so an ID you stored earlier works just as well.